**An MCP server asks a question during a non-interactive Claude Code run**

Elicitation lets an MCP server ask for input in the middle of a tool call. In Claude Code's non-interactive mode, the call's time limit can expire with that request still open. Versions earlier than v2.1.310 reported only the timeout, ending at `timed out after <N>s`. From v2.1.310 the cause is stated too, in a result that begins `MCP server "<name>" tool "<tool>" timed out after <N>s. The server asked the user a question, and no answer came before the time limit.`